**Q: Found a block in my Claude API agent's prompt that has no visible effect in transcripts. Delete it for savings?**

Don't count on savings. Check the corrected engagement count: the number of times transcripts show the artifact the instruction demands, minus the prompt's own occurrences of that marker. A count near zero means your model is ignoring the text. It is dead weight, and dead weight is nearly free while prompt caching covers it, so deleting it will not cut cost.

That reasoning depends on the cache working. Verify that `cache_read_input_tokens` is nonzero in responses and that the cached prefix has no dynamic content. For real cost reduction, look at instructions that trigger extra actions such as additional tool rounds.